Raising effort on a single Claude model can deliver about the same gain as adding a second model for it to consult. Anthropic's coding benchmark showed this: the flagship executor-and-frontier pairing came out near the results the executor reached through its own effort settings. Two measurements therefore come first on a Claude API workload, namely an effort sweep and the price of running the stronger model by itself. Only after those is it time to consider the advisor pattern.